**`limit` on List Vaults**

The `limit` query parameter sets the maximum number of vaults that one page may contain in a response from List Vaults (`GET /v1/vaults`), a beta endpoint of the Claude API. It is optional, and its format is an int32 number. When it is left out, the value 20 applies. The largest value allowed is 100.

```bash
curl "https://api.anthropic.com/v1/vaults?limit=100" \
    -H 'anthropic-version: 2026-10-21' \
    -H 'anthropic-beta: managed-agents-2026-04-01' \
    -H "Authorization: Bearer $ANTHROPIC_API_KEY"
```